Input and output token prices on the Claude Platform stayed the same between Anthropic's 5.5 models and the 5.6 models, according to Anthropic's changelog. A developer moving to the newer releases uses the identifier `claude-sonnet-5-6` or `claude-opus-5-6`. Those strings, written with hyphens, correspond to Claude Sonnet 5.6 and Claude Opus 5.6 respectively.